Sending authorization values server to server in the Sign in with Claude beta takes one JSON object. Set `response_type` to "code" and `code_challenge_method` to "S256". Identify the app with `client_id` and `redirect_uri`, and give a `scope` such as "openid email". Add the per-click `state`, `nonce` and `code_challenge`. An app that authenticates with a client assertion finishes with `client_assertion_type` and `client_assertion`, while an app with a client secret sends `client_secret` in their place. `POST` the object to `https://auth.claude.com/v1/oauth/par`, the pushed authorization request endpoint.